`created_at` on a `ccr_session_deleted` activity gives the time a session in the cloud was deleted, not the time the record reached the Claude Compliance API Activity Feed. The record can arrive hours or days after the Compliance API or the organization's retention policy deletes the session's chat. Because it lands with an earlier timestamp, collecting it means querying older time windows again and deduplicating the results on `id`.